Someone who reads only the first sentence of a Claude Fable 5 wrap-up should learn what happened or what was found. After a debugging task, for instance, the finding goes at the top and the reasoning behind it follows. The test is what the user would want upon asking for just the TLDR. A brevity prompt requests this ordering with four words: "Lead with the outcome."